RAG poisoning (RAG stands for retrieval-augmented generation) introduces malicious data into vector databases through poisoned sources, direct uploads or over-trusted pipelines. As Anthropic's guide "Zero Trust for AI Agents" describes it, the AI agent retrieves this contaminated context when answering queries and, as a result, produces false answers or executes targeted payloads.